The Risotto plugin for Claude includes six tools for working with tickets and two for ticket comments. The ticket tools are `list_tickets`, `get_ticket`, `create_ticket`, `update_ticket`, `resolve_ticket` and `escalate_ticket`. Comments on tickets are handled by `list_ticket_comments` and `add_comment`. All eight appear in the tool list on the plugin's Claude marketplace page.